**Q: Which Zoom webhook events track a meeting from creation to finish?**

Five events in the partner-built Zoom plugin's meeting-lifecycle example cover the meeting itself:

| Event | When it fires |
|---|---|
| `meeting.created` | The meeting is created |
| `meeting.updated` | Meeting details changed |
| `meeting.deleted` | The meeting is deleted |
| `meeting.started` | The meeting begins |
| `meeting.ended` | The meeting ends |

These line up with the lifecycle that the example walks through: create, update, start, end and delete. The event name arrives in the `event` field of the webhook body, so a handler can branch on it. The same list of key events also has entries for participants joining or leaving and for cloud recordings.